**Giving an eval task the material it needs**

Anything a task depends on has to be supplied by the eval case, either written directly into the prompt or provided by setting up the workspace beforehand. A prompt asking for a commit message can describe the change in its own text, for example that `getUser` was renamed to `fetchUser`. The reason is that `claude plugin eval` in Claude Code starts each run in an empty working directory.